**Q: New to this. How does a Claude Managed Agents session know which skills in my GitHub repository to use? Is there a registration step?**

Discovery is automatic and based on location. From August 7, 2026, a Claude Managed Agents session that mounted a GitHub repository picked up any skills found in the `.claude/skills` directory at the root of that repository. Put your skills there and mount the repository on the session.

Two details affect how you work with it. The discovery happens at session start, so have the skills in the repository before the session begins. The scope is also that one session: the discovered skills are available to the agent for the session that mounted the repository.